# Reference: `downloads.claude.ai` and `releases.claude.com` in Claude Desktop on 3P

These two hosts have similar names and different jobs in Claude Desktop on third-party (3P). Both take HTTPS on port 443, and the perimeter firewall allows them by hostname.

## What needs `downloads.claude.ai`

| Use | Condition |
| - | - |
| VM workspace bundle and Claude CLI binary | Devices that use the standard installer, whatever the settings |
| Update binaries | `disableAutoUpdates` is `false` |
| Python-based desktop extensions | The extensions are enabled, unless `disableAutoUpdates` is `true` |
| SSH remote sessions | `sshHostAllowlist` is set |

Python-based desktop extensions need more than this one host. They also require `github.com`, `objects.githubusercontent.com`, `release-assets.githubusercontent.com`, `pypi.org`, and `files.pythonhosted.org`.

## What needs `releases.claude.com`

| Use | Condition |
| - | - |
| Update feed | `updateViaUpdatesHost` is `true` |
| Site safety check of the built-in browser | `builtinBrowserEnabled` is `true` |

## How the two hosts divide updates

An automatic update involves a feed and a binary. While `disableAutoUpdates` is `false`, the feed hosts to allow are `claude.ai` and `api.anthropic.com`, with `api.anthropic.com` also serving the Linux feed. Turning on `updateViaUpdatesHost` swaps `api.anthropic.com` for `releases.claude.com` as the place where the app reads the feed, which removes the updater's need for `api.anthropic.com`.

The setting leaves binaries alone. Allowing `releases.claude.com` doesn't make `downloads.claude.ai` unnecessary, because update binaries come from `downloads.claude.ai` in either configuration. The reverse also holds: a deployment that never sets `updateViaUpdatesHost` still needs `releases.claude.com` once it turns on the built-in browser.